# Self-test: five situations with Claude's web fetch tool

Web fetch retrieves webpages and PDFs for Claude on the Claude Platform. Work out each case before reading its answer.

**1. A Messages API conversation already holds several PDFs and screenshots. Fetching one more PDF returns `content_too_large`. What can you try?**
Remove some of the earlier PDFs or images. They count toward the request's PDF page and size limits, which the new file would have exceeded.

**2. A URL leads to a ZIP archive. Can the same error code appear?**
Yes. For content that isn't text, HTML or PDF, the API estimates whether it fits in the remaining context window and can return `content_too_large` if not. Fetches from dynamic filtering, where Claude runs code to filter content before it reaches the context, skip that check.

**3. A `web_fetch_20260318` tool has `"response_inclusion": "excluded"`, yet a fetch result arrives complete. Name two legitimate causes.**
Either Claude called web fetch directly, or the fetch came from a code execution call that paused before completing. The API always returns both kinds in full so that you can send them back in the next request.

**4. Where does a Claude Managed Agents developer cap fetched text and restrict domains?**
On the `web_fetch` entry of the agent toolset, which accepts `max_content_tokens`, `allowed_domains` and `blocked_domains`.

**5. One app displays the API's output as is. Another rewrites it and blends in house content. How does each handle citations?**
The first includes citations to the original source. The second displays citations as appropriate, based on consultation with its legal team.